**Q: My Claude Code slash command pulls in files with @. What should I be checking before I share it?**

The command-development skill, part of the plugin-dev plugin in Anthropic's `anthropics/claude-plugins-official` repository, covers this in its testing-strategies reference. It calls this stage Level 5, File Reference Testing, and lists four things to check. First, confirm that the @ syntax, which is how a command refers to a file, actually loads the file's contents. Second, see how the command handles a path to a file that doesn't exist. Third, check that large files are handled appropriately. Fourth, make sure the command works when it has more than one file reference.